A lawyer checking why an IP deadline falls on a given date can read the basis line, such as "5th-6th anniversary of registration", printed for every item due within the reporting window. Those items also list the action, the due date and any agent or docket ID on record. Items already past due get other fields: the action, the original due date, the grace end date and whether the status is grace or lapsed. Both entry formats belong to `/ip-legal:portfolio --report` in the ip-legal plugin of Anthropic's claude-for-legal repository.